**I mostly care about logging hours. Of the PointOne tools Claude gets, which ones deal with time entries and which with timers?**

Eight of the 16 tools in the PointOne connector for Claude fall into those two groups. Five handle time entries: `create_time_entries`, `list_time_entries`, `update_time_entry`, `delete_time_entry` and `release_time_entries`. Three handle timers: `start_timer`, `stop_timer` and `get_active_timer`. PointOne is an AI-powered timekeeping and billing-compliance platform for law firms, and its connector lets users create, update and archive their own time entries, start and stop timers, view active timers, and submit eligible entries for billing after confirmation. The user's permissions, firm settings, ownership restrictions and ethical walls apply to all of these actions.